After editing her configuration, Priya, a data analyst, opens "Manage connectors" in Claude Desktop and finds no "filesystem" entry. She expected the Filesystem Server, a local Model Context Protocol (MCP) server that gives Claude file tools, to be listed there.

Five checks cover a local MCP server that fails to appear:

1. Quit Claude Desktop completely and start it again.
2. Check the syntax of `claude_desktop_config.json`, the JSON file that tells Claude Desktop which servers to run.
3. Confirm that the file paths in that file are valid and absolute, not relative.
4. Read Claude Desktop's MCP logs to learn why the connection is failing.
5. Start the server by hand in a command line and watch for errors.

On her Mac, the last step is this command, with her own username substituted:

```bash
npx -y @modelcontextprotocol/server-filesystem@2.4.1 /Users/username/Desktop /Users/username/Downloads
```